**Auto mode and the models Claude picks in Cowork**

Auto mode support limits which model Claude selects when you ask it to change models, either in a Cowork project's chat (for new threads) or in a single thread. Claude doesn't pick a model that Claude Desktop knows can't run Auto mode, such as Claude Haiku 4.5. While that chat or thread is in Auto mode, it also doesn't pick a model that Claude Desktop can't recognize. You can choose any model yourself in the project's settings or in the thread. This applies where the organization deploys Claude Desktop with its own model provider and has turned on the project coordinator.